# Design note: one admin layer for vaults, credentials and memory stores

An internal admin tool written with the Anthropic Rust SDK has to manage three kinds of Managed Agents object from the beta namespace: vaults, the credentials nested under a vault, and memory stores. A shared layer suits them because all three accessors expose `create`, `retrieve`, `update`, `list`, `delete` and `archive` in the same layout.

Each object has a collection path and an item path. `create` is a POST and `list` is a GET on the collection path. `retrieve`, `update` and `delete` are GET, POST and DELETE on the item path, and `archive` is a POST to the item path plus `/archive`.

| Accessor | Collection path | Item path adds |
| --- | --- | --- |
| `client.beta().vaults()` | `/v1/vaults` | `/{vault_id}` |
| `client.beta().vaults().credentials()` | `/v1/vaults/{vault_id}/credentials` | `/{credential_id}` |
| `client.beta().memory_stores()` | `/v1/memory_stores` | `/{memory_store_id}` |

Return types follow a pattern too. `create`, `retrieve`, `update` and `archive` return the object type: `BetaManagedAgentsVault`, `BetaManagedAgentsCredential` or `BetaManagedAgentsMemoryStore`. `list` wraps that type in `Page<...>`, as in `Page<BetaManagedAgentsMemoryStore>`. `delete` returns a separate type: `BetaManagedAgentsDeletedVault`, `BetaManagedAgentsDeletedCredential` or `BetaManagedAgentsDeletedMemoryStore`.

Params types differ by accessor, for example `VaultCreateParams`, `CredentialCreateParams` and `MemoryStoreCreateParams` for creation, and `VaultListParams`, `CredentialListParams` and `MemoryStoreListParams` for listing. Credential paths always include a vault ID.

The layer shouldn't be stretched to other objects. Deployments and session threads have `archive` without `delete`, and session resources have `delete` without `archive`.